A supply chain manager needs outside heat-treating prices for a job being quoted, and she wants her buyer, not software, to pick the vendor. The `supplier-quote-request` skill in Anthropic's Claude for Manufacturing plugin runs the bidding loop on those terms. Candidates come from the plant's approved supplier list. It drafts one email per supplier for the buyer to send. A tracker chases suppliers who have gone quiet without ever closing the event on them. Each bid is read into one shape, with a list of what it left out, and the skill produces a side-by-side comparison per quantity break with a recommendation. It never awards the business. Once the buyer decides, the skill records who decided and when, and the winning price flows into the customer quote as a sourced outside-processing line.